The status of data residency, the Claude Platform controls over where data is processed and stored, is Available on three platforms. On the Claude API and on Claude Platform on AWS, it covers both the Messages API and Claude Managed Agents. On Claude Models on Google Cloud (Anthropic managed), only the Messages API is listed. Support is restricted to select models, and each platform has its own list: 18 models on the Claude API, 14 on Claude Platform on AWS and 17 on the Anthropic-managed Google Cloud offering.